**What are the valid values for making Claude think harder or lighter, and where in the request do they go?**

The setting is the `effort` parameter, and it belongs inside `output_config`. It steers depth under adaptive thinking, the Claude API mode in which Claude determines when and how much to think. No token budget is involved in this mode.

```json
{
  "model": "claude-sonnet-5-6",
  "max_tokens": 16000,
  "thinking": {"type": "adaptive"},
  "output_config": {"effort": "medium"},
  "messages": [{"role": "user", "content": "Review this rollout plan for gaps."}]
}
```

Five levels exist. In order from the least thinking to the most, they are `low`, `medium`, `high`, `xhigh` and `max`. The top two come with a condition: support for `xhigh` and `max` depends on the model, so confirm that your model supports them before you send either value.